The `_meta.io.modelcontextprotocol/*` fields hold per-request protocol metadata in Model Context Protocol (MCP) revision 2026-07-28. Every request uses them to carry its protocol version and the client's capabilities. These fields are part of the message body, which is where all MCP protocol metadata travels in this revision, on any transport.